Moving to a neighboring page of agent sessions in the Claude API uses the same query parameter, `page`, in both directions; only the cursor differs. A `next_page` value moves forward. The cursor for going back is `null` on the first page and is returned by `GET /v1/sessions` in the beta Sessions API and by no other endpoint. That backward cursor is the `prev_page` response field.